**Lab exercise: a long afternoon of organization admin with `ant`**

*Prerequisites.* You need the latest version of `ant` (the Claude Platform CLI) to manage an organization through the Admin API, and you need the admin role to sign in with the `org:admin` scope. A usual sign-in works in one workspace, while this one can change things across the organization. Organization webhooks are outside this lab, because they need a different way of signing in.

*Step 1.* Open a shell that you reserve for administration and run:

```bash
ant profile list
unset ANTHROPIC_API_KEY
ant auth login --profile admin --admin
export ANTHROPIC_AUTH_TOKEN=$(ant auth print-credentials \
  --profile admin --access-token)
```

Write down the profile that carries an asterisk in the list. It is the active profile, the one used by commands that name no profile, and you will switch back to it later. After the login, `admin` is active in your other shells as well, so clients there that rely on the active profile can act as an admin until you switch back.

*Step 2.* Run `ant organization:users list` and confirm that your organization's members appear.

*Step 3.* Explain the `unset` line. While `ANTHROPIC_API_KEY` has a value, the SDK and the CLI prefer the key over the token. With it cleared, both send the exported token on every call from this shell, whichever profile is active.

*Step 4.* Keep working until a request returns 401. The token is short-lived, and nothing refreshes the variable. Run the `export` command again, which fetches a new token if the old one has expired. Should 401s persist, repeat the same `ant auth login` command, followed by the `export`.